Years of tuning went into a chess coaching app's cap on reply length, and nobody ever touched how hard the model works on each position. Now the app is moving from Claude Opus 5 to Claude Opus 5.6, and the developer hopes to carry both choices over untested.

The Claude Opus 5.6 migration checklist asks for two things here from every starting model: test several effort levels, and revisit the output token limit.

For this app, both have concrete reasons. The default effort on Claude Opus 5.6 is lower than on Claude Opus 5, and code from that model should set the effort level explicitly. Thinking can't be disabled on Claude Opus 5.6 either, so the app has to budget for thinking tokens. The developer runs the same set of positions at several effort levels, compares the coaching, and then resets the output limit.